**What does Claude get to learn about a download, both when it works and when it fails?** *I'd like to know what I control.*

In the browser toolset of the Python and TypeScript SDKs (beta), you control two things.

For a download's `path`, the SDK puts it in the state report only if both of these hold: the file policy has `expose_download_paths` (TypeScript: `exposeDownloadPaths`) set to true, and the file is inside the download directory. With the option false, or with the file saved somewhere else, the path is left out.

For a failure, your driver writes the `error` of the `download_failed` state change. Use a fixed phrase such as "The download failed." Don't copy an exception's text into it, since that text can contain the path or the URL.